A finance-minded program coordinator wants to tally afterward how much time and how many tokens each stage of a code port consumed, in a file she can load into a spreadsheet.

The Claude Code Migration Kit's prompt `prompts/01-dependency-map.md` has Claude append one timestamped line for the step to `migration/cost-log.tsv`. If the file is absent, Claude creates it with this header:

```
step\ttimestamp\twall_clock_min\ttokens\tsubagents\tmodel
```

Real values go in where available, and `unknown` goes in where they aren't. The format is plain tab-separated values with no `key=` prefixes. The prompt shows exactly what a valid row looks like:

```
3	2026-06-11T14:02Z	21	2035336	35	claude-sonnet-4-6
```

The step number and values vary from row to row, but the format doesn't.